**Q: A colleague told me the Deel plugin for Claude can check visa requirements and pull compliance paperwork. Is that accurate?**

Your colleague is right. The tool list on Deel's page in the Claude marketplace includes three compliance and visa tools:

- `check_visa_requirement`
- `download_employee_compliance_document_template`
- `download_submitted_compliance_document`

The first is the visa check. The two download tools differ in what their names point to: one fetches a template for an employee compliance document, and the other fetches a compliance document that has been submitted. All three belong to the Deel plugin, which connects Claude to your Deel account.